When a security topic about the Model Context Protocol (MCP) needs to be triaged and handed to the right owner, or a Working Group proposal needs its scope worked out, that happens in a 45-minute meeting held monthly. The topics discussed there come from an agenda that is published beforehand. The meeting is the forum call of the MCP Security Interest Group.